The agri-mcp.tcit.cl connector, which connects Claude to the AGRI farm-management platform, marks two kinds of tools by what they do. Read tools are marked read-only, and delete tools are marked destructive. According to the connector's Claude marketplace listing, this marking is there so that Claude asks before making irreversible changes in the user's AGRI environment.